Tool results from computer use and browser use are a second token cost on the Claude API, separate from the overhead of declaring either toolset. Screenshots and zoom images that come back in results are billed as image input. Other results returned to Claude consume tokens too. For browser use, those text results include accessibility trees, page text, and console or network entries. For computer use, they are the tool execution results.